# Advice column: a solo developer starting a first Claude API project

**Question.** I subscribe to Claude Max and want to build a small assistant that sends the same long reference text with every request. My hosting may move to a cloud provider later. What from the October 2026 announcements matters to me?

**Answer.** Three announcements from October 7, 2026 apply.

Start with your subscription. Claude Max, Ultra, and Team plans began to include monthly API credits on that date, so claim yours before you plan a budget for experiments.

Your repeated reference text is a candidate for prompt caching, where a cache write stores the content and a cache read reuses it. If you choose Claude Sonnet 5.5, the read price was halved that day, from $0.20 USD to $0.10 USD per million tokens, or from 0.1x to 0.05x of the base input price. Cache writes and all other prices stayed where they were. Treat that figure as belonging to Claude Sonnet 5.5 alone. Cache read prices differ by model, so look up the rate again if you switch.

As for moving later, Claude Haiku 5.5 (`claude-haiku-5-5`) launched that day on five channels:

1. The Claude API
2. Claude in Amazon Bedrock
3. Claude Platform on AWS
4. Claude Models on Google Cloud (Google managed)
5. Claude in Microsoft Foundry

A prototype built on Claude Haiku 5.5 through the Claude API therefore uses a model that was also offered through AWS, Google Cloud, and Microsoft Foundry from its first day.